**I'm fairly new to MCP and a bit nervous about hooking Claude up to our BlueConic tenant. I assume the BlueConic plugin is a hosted service that can also change records once it's connected. Have I got that right?**

No, that is mistaken on both points. According to its Claude marketplace listing, BlueConic MCP runs locally. The endpoints it turns into MCP (Model Context Protocol) tools are BlueConic's read-only GET endpoints, so the tools it gives Claude are for reading data. To build that tool set, BlueConic MCP loads your tenant's OpenAPI specification, the machine-readable description of the API, when it starts up. The GET endpoints are then exposed as tools that Claude can call.